On his first morning in the company's new satellite office, paralegal Andre finds that Claude denies him access. It worked at the main office on Friday, the new site is an official workplace, and he isn't sure whom to ask.

His employer has a Claude Enterprise plan with IP allowlisting, an Enterprise-only feature that denies access when a request comes from an IP address outside the organization's approved list. Users who believe they're being blocked in error should contact their IT administrator, so that is Andre's next step. It is possible that the satellite office's CIDR range, its block of IP addresses, was left off the list. The organization shares its CIDR ranges with its Anthropic Contact or the Anthropic Support team, who can add them to the account's allowlist.